**How can I see what network traffic a web page made when Claude is using the browser tools?**

Use the `read_network` tool in the browser toolset of the Claude Messages API. Its input type is `BrowserReadNetworkInput`. It returns the network requests recorded for a tab, one line per entry, with the method, URL, status, MIME type and timing of each.

The recording window has two limits. It starts when the driver attached to the tab, and each call covers only what was recorded since the last read. For a tab that existed before the driver attached, an empty result does not mean that the page made no requests, because earlier traffic falls outside the recording.